# Decision guide: Claude Tag or Claude Managed Agents?

Claude Tag and Claude Managed Agents are separate products, configured in different places. Claude Tag is Claude working in Slack channels and DMs, with its settings on claude.ai. Claude Managed Agents is for developers: a pre-built agent harness that runs in managed infrastructure.

| Your goal | Product | Where to go |
| :- | :- | :- |
| Change how Claude behaves in Slack | Claude Tag | `claude.ai/admin-settings/claude-tag` |
| Define an agent's model, system prompt, tools, MCP servers, and skills | Claude Managed Agents | The Managed Agents API on the Claude Platform |
| Choose between a cloud sandbox and a self-hosted sandbox on your own infrastructure | Claude Managed Agents | Environments, which select where sessions run |
| Run a developer-defined agent on a cron schedule | Claude Managed Agents | Scheduled deployments |
| See when a Slack channel's routines run | Claude Tag | The **Scheduled tasks** tab of the channel's Configure page |

**Check access first.** Using Claude Managed Agents requires a Claude API key.

**Keep the two kinds of scheduling apart.** A Claude Tag routine belongs to a Slack channel, and the **Scheduled tasks** tab shows its schedule, status, and last run. A scheduled deployment belongs to Managed Agents and runs an agent defined on the Claude Platform.

**Don't expect settings to carry over.** The products share none. No control in Claude Tag admin settings configures a Managed Agent, and creating an agent on the Claude Platform leaves Claude's behavior in Slack unchanged. A team that uses both products configures each one separately.